`oauth.requestRefreshToken`, `oauth.scopeOnRefresh` and `oauth.revokeOnClear` are per-server OAuth switches in an MCP Inspector catalog. The first (default `true`) decides whether the client declares the `refresh_token` grant when it registers. The second (default `false`) decides whether a refresh-token request carries `scope`. The third (default `true`) decides whether clearing the server's OAuth state also revokes the grant at the authorization server (RFC 7009). Each is written to the file only when it differs from its default.